In the Anthropic SDK for Python, some hand-written methods repeat the parameters of a generated method: `stream` and `parse` both repeat those of `create`. Reviewers check that any such method comes with a sync test and raise an Important finding when it has none. REVIEW.md in anthropics/anthropic-sdk-python names the tests that satisfy this rule:

```
assert_signatures_in_sync
assert_overloads_in_sync
```